**Cleaning up after a web-plus-desktop job in TypeScript**

When an error interrupts a bike shop's parts-lookup job, the browser and desktop sessions are never closed. The job reads part numbers from a manufacturer's site and enters them in a desktop inventory program, using Claude Opus 5.6 with the TypeScript SDK's beta browser and computer toolsets. Closing both instances in a `finally` block fixes the leak.

```typescript
const browser = new MyBrowser(backend, { urlPolicy });
const desktop = new MyDesktop(display, { confirm });
try {
  const runner = client.beta.messages.toolRunner({
    model: "claude-opus-5-6",
    max_tokens: 1024,
    tools: [browser, desktop],
    messages: [
      { role: "user", content: "Enter the part number on example.com in the inventory program." }
    ],
    stream: true,
    runToolsEagerly: true
  });
  for await (const stream of runner) {
    console.log(await stream.finalMessage());
  }
} finally {
  await Promise.all([browser.close(), desktop.close()]);
}
```

Here `MyBrowser` and `MyDesktop` are the shop's own driver classes. `urlPolicy` is called before each `navigate` to a URL, `confirm` approves or refuses each call, and `runToolsEagerly` lets a call start before the response ends.